**Message threads: ZDR status and retention**

Message threads, the Claude Messages API beta enabled by the `message-threads-2026-08-12` header and the `thread` field, are not ZDR eligible. Using them has no effect on your use of other features that are ZDR eligible. While a thread exists, the API holds it in memory, encrypted under a server-managed key, and it is never written to durable storage. Deletion happens no more than 1 hour after the thread was last used.